**`system` messages in `messages` on Claude Sonnet 5**

`system` messages placed inside the `messages` array aren't supported by Claude Sonnet 5. This matters when you write your own retry of a refused request and Claude Sonnet 5 is the fallback model. Leave those messages out of the retry, and don't send a credit token, the token that redeems fallback credit. The messages should remain in the conversation history that you keep.